The `inferenceVertex` keys in Claude Desktop's baseline managed configuration, listed under v1.3036.0 (2026-04-16), configure Vertex AI, and all seven are strings. `inferenceVertexProjectId` is the GCP project ID, `inferenceVertexRegion` is the GCP region, and `inferenceVertexCredentialsFile` is the GCP credentials file path. `inferenceVertexOAuthClientId`, `inferenceVertexOAuthClientSecret` and `inferenceVertexOAuthScopes` hold the Vertex OAuth client ID, client secret and scopes. `inferenceVertexBaseUrl` is the Vertex AI base URL.